Output billed a second time and tools that may run twice are the cost of one kind of retry on a message thread (beta) in the Anthropic Ruby SDK. It is the retry that follows a failed automatic resume or leaving that resume's stream: the call restarts from its beginning. What survives is the call's container, plus `system_` and `tools` when that call created the thread. Other params fall back to the thread's own unless supplied again. When the container was started by that call, set `container` to `nil` first, or to only its `skills` if it has some, using `thread.update`.